# Before and after: behaviour that changed in Claude Code 2.1.218 and 2.1.219

Each entry compares earlier Claude Code behaviour with what a release replaced it with.

**Risky-command checks in auto mode.** Before 2.1.218, the dangerous-rm check, the background-`&` check and the suspicious-Windows-path check opened permission dialogs. After it, the auto-mode classifier, which makes permission decisions in auto mode, adjudicates them instead.

**Plan mode with auto.** Previously, a Bash command triggered a prompt when the static analyzer could not prove it read-only. From 2.1.218, the auto-mode classifier judges such commands.

**`/code-review`.** Review work used to fill the conversation. Version 2.1.218 moved the command into a background subagent, and it keeps stacked slash commands as its review target.

**`/deep-research`.** Claude could once launch it unprompted. As of 2.1.218 it starts only on manual invocation.

**Nested subagents.** Under the default set in 2.1.217, subagents did not spawn subagents of their own unless `CLAUDE_CODE_MAX_SUBAGENT_SPAWN_DEPTH` allowed deeper nesting. Version 2.1.219 moved the default depth from 1 to 3, and `CLAUDE_CODE_MAX_SUBAGENT_SPAWN_DEPTH=1` disables nesting.

**Opus and fast mode.** Opus 4.7 was part of fast mode until 2.1.219 removed it, after which `/fast` applied to Opus 5 and Opus 4.8. That release also made the newly added Claude Opus 5 (`claude-opus-5`) the default Opus model, with 1M context and fast mode priced at $10/$50 per Mtok (million tokens). It switched the claude-api skill's default to Claude Opus 5 as well, with a migration path from Opus 4.8.